**Updating an archived environment fails**

Once an environment in the Claude API is archived, it no longer accepts updates. A request that tries to change its name, description, metadata, scope or configuration through the beta Update Environment method is rejected with HTTP 400. Several other failures of this method share the 400 status, so the way to recognize this one is by its error code in the response body, which is `environment_archived`.